Customers of a wedding-planning service talk to an agent over many months, so the developer plans to give it a memory store. The agent will run on Claude Managed Agents on Amazon Bedrock, defined with the Anthropic Terraform provider (`anthropics/anthropic`, in beta, with `platform = "bedrock"`). Two fields in the draft remain open: the model and the tools.

On Amazon Bedrock, an agent's model is given as an inference profile ID, such as `us.anthropic.claude-sonnet-5-5`.

The memory store depends on the tools. The agent can use one only when its `tools` include this entry, keyed by type like the provider's other tool entries:

```hcl
{ memory_toolset_20261030 = {} }
```

The developer fills in the inference profile ID as the model and adds the memory toolset to `tools`.